**Task budgets in brief**

Task budgets give Claude a token budget that spans a full agentic loop, meaning the whole run of an agent working through a task. Developers set one in the Messages API with `task_budget`, which is nested under `output_config` and written as `output_config.task_budget`. The budget is advisory, so it acts as guidance on token use and should not be treated as an enforced cap.